**Credential choices for production Scribe pipelines**

Pre-signed URLs, or short-lived STS credentials only, may suit a production Zoom Scribe pipeline better than the approach in Zoom's sample code. That caution comes from the Zoom plugin's Scribe samples validation, which observes that the zoom/scribe-quickstart sample relies on environment-injected AWS credentials. It also reports that placing AWS credentials inside request payloads is common in Scribe's batch mode.